A "Reviewer flagged" line at the end of an itinerary signals that the critique raised a point which the planner (stored model `claude-sonnet-5`) could not verify from the APIs. To read the full draft and critique, a user looks at the rail, where both `agent.thread_message_*` events appear after `session.thread_created` and before the status events of the thread going idle. The chat condenses those same events into "to Plan reviewer" and "from Plan reviewer" chips. This display belongs to the road trip planner quickstart, a Managed Agents demo in anthropics/claude-quickstarts.